**Who does a customer call when a key step says "contact Anthropic"?**

They call the company that gave them the instructions. That platform company also does all the Claude Console work, which is why the customer passes over those steps and the ones titled "In Claude". Its organization ID is the one to enter wherever an Anthropic organization ID is requested, and owning a separate Anthropic organization doesn't change this. These rules govern how a customer reads the CMEK (customer-managed encryption key) guide for AWS KMS, Google Cloud KMS or Azure Key Vault when making a key for Enterprise Frontier Safeguards (EFS) on Claude Platform.